**`terraform destroy` on agents and deployments**

`terraform destroy` archives rather than deletes two Claude Managed Agents types in the Anthropic Terraform provider, and the archiving is permanent. On `anthropic_beta_agent`, it archives the agent along with that agent's deployments, so move any deployment you still want to a new agent beforehand. On `anthropic_beta_deployment`, it archives the deployment, and the schedule ends. Some provider resources have deletion protection, enabled by default, and while it's on the command stops with an error instead.